Code that assumes the first content block holds the answer can break after a move to Claude Fable 5.2 on the Messages API. The first position may hold the model's reasoning rather than its reply, which makes `content[0].text` the wrong thing to read. Checking each block's `type` and selecting the `text` ones fixes the read path. Agents that call tools have a second duty: when they submit tool results, they return the reasoning blocks exactly as received, even those with nothing in them. Those reasoning blocks are the ones whose `type` is `thinking`.